To brief a case in their own class format, a student using Anthropic's law-student plugin from the claude-for-legal repository runs `/law-student:case-brief`. Feedback on an IRAC essay, covering structure, issue-spotting, rules, analysis and organization with no rewriting, comes from `/law-student:irac-practice`. A class outline that grows step by step in the student's format and subject is the job of `/law-student:outline-builder`. All three appear in the capability list offered at the end of the plugin's cold-start interview.